Sharing and publishing are two ways to distribute a Claude plugin inside a Team or Enterprise organization, and they differ in reach and approval. Sharing delivers the plugin only to people you name, with no approval step. Publishing puts it in the organization's library and can reach the whole organization. When the **Publishing** setting is **Requires review**, a published plugin waits for an Owner's approval, although someone who can approve what members publish can have their own plugin skip that review.